The Sales/BD (business development) tear sheet in the S&P Global plugin is, by the tear-sheet skill's own description, the most narrative-driven of its tear sheet types: "It reads like a briefing memo, not a data sheet." Financial content is simplified to scale and trajectory, meaning how large the company is and which way it is heading. The default length is 1-2 pages. No strict convention governs that length, and the skill asks for readability to be prioritized over compression.